**Q: Every fast mode request we've written sends the `fast-mode-2026-02-01` beta. I assume Claude Opus 5.5 needs it too on Claude Models on Google Cloud (Anthropic managed)?**

Leave the flag out. On that Anthropic-operated platform, Claude Opus 5.5 gets fast mode from a single field on a plain Messages request:

```json
{
  "speed": "fast"
}
```

Add it to the request body and send the request without `fast-mode-2026-02-01`. That beta belongs to the Claude Opus 5 fast mode research preview on the first-party Claude API, which may be where your habit comes from.

If you also run Managed Agents on this platform, the choice is narrower: Claude Opus 5.5 is the only model with fast mode in Managed Agents there.